**I'm writing a helper that extends a paused Managed Agents session's budget. Is "old cap plus a little" a safe formula?**

No. Start from the session's reported `usage.list_cost` instead of the old `max_list_cost`. In Claude Managed Agents (beta), the model request that crosses the cap runs to completion, so the consumed list cost (spend priced at public list rates) usually sits a fraction past the old cap when the session pauses. The new cap must be strictly greater than that consumed cost, or the update fails with a 400 error.

Set the new amount a cent or more above the reported figure. That figure is rounded to whole cents and can sit a fraction below the exact cost that the check uses. If `usage.list_cost` reads `"128"` on a cap of `"125"`, send `"129"` or more.